**Q: Our leadership wants to run our AI agent rollout as a normal IT project. Has anyone argued that the framing changes the payoff?**

Accenture made that argument in Anthropic's 2026 State of AI Agents report. It described two kinds of companies and predicted different results for each. In its words, "Companies treating this as a technology implementation challenge will see incremental gains." The other group, it said, fares differently: "Those recognizing it as a reinvention imperative will create compounding advantages that become impossible to replicate." Accenture linked this to its view that returns depend on a company's willingness to redistribute authority, redesign workflows and trust intelligent systems with consequential decisions. This was Accenture's forecast for 2026.